The file requirement for your own CA (certificate authority) certificate on a Claude Enterprise MCP tunnel has three parts. The file contains exactly one certificate, that certificate is PEM-encoded, and the size is at most 8 kB. A file that bundles several certificates, uses a different encoding, or exceeds 8 kB falls outside the requirement. The rule isn't tied to a certificate option, so it holds for both "Your own CA" and "Your own server certificate".